Three different POST requests change environments on Claude Platform on AWS, and AWS IAM treats each as its own action in the `aws-external-anthropic` namespace. Posting to `/v1/environments` to make a new environment needs `CreateEnvironment`. Posting to `/v1/environments/{id}` to modify an existing one needs `UpdateEnvironment`, and posting to `/v1/environments/{id}/archive` needs `ArchiveEnvironment`. The other verbs follow the same pattern: removing an environment with `DELETE /v1/environments/{id}` is authorized by `DeleteEnvironment`, while fetching the collection with `GET /v1/environments` is authorized by `ListEnvironments`.